# Troubleshooting: A Tool-Heavy Claude API Agent Degrades Mid-Session

**Symptom.** An agent that reads many files and calls external APIs recalls earlier material less accurately as the session goes on. Token counts keep climbing, yet the hard context limit has not been reached.

**Likely cause.** Everything the session produces piles up in the context window: tool results, the model's reasoning and the user's messages. A fuller window brings context rot, the effect in which accurate recall of information in context declines as the token count rises. Since this happens ahead of the limit, spare capacity does not prove that the agent is using its context well. If growth continues, you will either hit the token limit or pay for tokens that no longer contribute.

**Diagnosis.** Work out what dominates the window. When the answer is large tool results that could be fetched a second time, such as file reads and API responses, the problem is bloat from tool use.

**Fix.** Apply tool-result clearing, which discards old, re-fetchable results but preserves the record that each call took place. The Claude Cookbook on context engineering (published March 20, 2026) uses `clear_tool_uses` to cap in-session token growth in this situation, and it covers testing clearing configurations against the tool-use pattern of your own workload.

**Related options.** Two other levers address how much reaches the window in the first place. Programmatic tool calling keeps large results outside the context window altogether. Subagents take on work in their own isolated context.

**If tool results are not the main cause.** A long analytical conversation points to compaction, which summarizes the window. Knowledge lost between sessions points to memory, where the agent writes notes to persistent external storage.